A Claude for Government member who receives a new computer may want to bring along chats, Cowork tasks, files, projects, and memory from Claude Desktop. That data can travel in a zip file, exported from one machine and imported on the other, though the file has no encryption. Members can do this only after an administrator turns on **Export and import between computers**, which starts out switched off.